# Decision guide: should Claude Code block on its subagents?

Claude Code can run a subagent, a helper with its own context window, in two ways. A foreground subagent stops the main conversation until it finishes and relays permission prompts to you along the way. A background subagent runs alongside you. Use these cases to choose a setup.

**You want to keep working while subagents run.** Change nothing. Out of the box, whatever subagent Claude spawns from the main conversation begins in the background, apart from `web-fetch`.

**You script with `claude -p` or build on the Agent SDK.** Waiting is already possible there. Claude may decide to wait, and you can also request it in the prompt.

**You work in an interactive terminal, VS Code, or a desktop app session on your machine, and sometimes need a result first.** Turn off fork mode, which is on by default in these sessions, by setting `CLAUDE_CODE_FORK_SUBAGENT` to `0`. You can then ask for a wait task by task.

**You want Claude to finish every subagent before moving on.** Set `CLAUDE_CODE_DISABLE_BACKGROUND_TASKS` to `1` instead of turning fork mode off:

```bash
CLAUDE_CODE_DISABLE_BACKGROUND_TASKS=1 claude
```

This option reaches further. Background commands are switched off as well, and **Ctrl+B** no longer sends anything to the background.

**The work is a skill with `context: fork`.** The state of fork mode makes no difference here, because such a skill follows Claude Code's rules for running skills in a subagent.